**Fetching the new Agent Proxy version ahead of a restart**

Between updating Claude Code on the VM and restarting the service, there is a step that puts the newly pinned proxy version on disk while the live self-hosted Agent Proxy goes on running its old version. The output is either `downloaded` or `already cached:`, and the version switch waits for the restart. The step is `claude self-hosted-agent-proxy download`, run as the proxy's account. Adjust the account and `claude` path to match your unit:

```bash
sudo -u agent-proxy -H /var/lib/agent-proxy/.local/bin/claude self-hosted-agent-proxy download --key-file /etc/agent-proxy/agent-proxy-key
```